A university research institute has agreed that staff should sign in to Claude again every two weeks. Marek, an Owner of the institute's Enterprise organization, has been asked to put the rule in place.

The feature he needs is Shortened session length, which sets a maximum session length for all users. In an Enterprise organization, the steps are:

1. Log in as an Owner, a Primary Owner, or a member with a custom role that has Identity & Access set to "Can manage."
2. Find the Security section.
3. Click "Enable" beside Shortened session length and pick a duration from the dropdown. For two weeks, Marek picks 14 days.
4. Click "Enable" to confirm.

He should warn colleagues first, because existing sessions older than the selected duration expire immediately and those users are directed to sign in again.